How long should a greenhouse operator wait before stopping sandboxes, now that its crop-log agents show no running sessions? The company uses self-hosted Claude Managed Agents on Docker Compose with the egress gateway, and the agents write observations to memory store files.

Idle sandboxes need time to save those files before an upgrade. Look up `CMA_SANDBOX_MAX_IDLE` in the old `.env` and wait 1 minute longer than that value. By default, the wait comes to 2 minutes. Then go to the old Compose directory and stop the sandboxes, adding `cma-egress` because this stack uses the egress gateway:

```bash
docker compose stop sandbox cma-egress
```

Without the gateway, the command is `docker compose stop sandbox`. Leave the rest of the stack running, since the backup that follows needs its database.